**Q: Windsor.ai for Social Ads: which connector, which host?**

The connector is named Windsor Social Ads, and it connects to `mcp.windsor.ai`. It is included in the Windsor.ai for Social Ads plugin, which Windsor.ai makes and lists in the Claude marketplace for working on paid social campaigns in Meta Ads, TikTok Ads, LinkedIn Ads, Pinterest Ads and Snapchat Ads. The two names are easy to mix up: Windsor.ai for Social Ads is the whole plugin, with its skills, commands and agents, and Windsor Social Ads is the connector inside it.